Claude Code's recommended installation method on macOS and Linux is a single shell command that downloads an install script from claude.ai with `curl` and pipes it to `bash`:

```bash
curl -fsSL https://claude.ai/install.sh | bash
```

The README of Anthropic's anthropics/claude-code repository labels this method "Recommended" for both operating systems. Claude Code is Anthropic's agentic coding tool for the terminal.